A field inspector completes his agency's single sign-on in Claude Desktop without trouble, then sees a message that he hasn't been added to an organization. The help desk resets his password, and nothing changes.

Single sign-on is working; the missing piece is a routing rule. Claude for Government creates user accounts in one of two ways: at each person's first sign-in through a routing rule, or ahead of time through SCIM. When sign-on succeeds but users are told they haven't been added to an organization, a routing rule must cover them. An administrator should make sure a rule includes the inspector, and the Readiness page is also a place to check.